The owner of a small yoga studio gets a drafted renewal message for her members and wonders whether it is sitting in a send queue, about to go out before she has reread it. In the worked example for the social-content-engine skill in Anthropic's small-business plugin, the answer is no. The example's made-up HVAC company has a text-only email planned for Jul 11 about service-plan renewals, and Claude does not queue it anywhere. It says so when handing the work over: "The email for Jul 11 is above. Paste it into your email tool when you're ready — I haven't queued it anywhere." The owner copies the text into their own email tool and picks the moment. This matches the plugin's README, which says every skill pauses before taking action and that "nothing sends, posts, or gets paid without your say-so."